# Code review: a per-key usage report on the Claude API

The request under review calls `GET /v1/organizations/analytics/usage`, the Claude API's beta token usage endpoint, which needs an Admin API key or the `read:analytics` scope and is unavailable with HIPAA readiness enabled. The author wants everything that one API key authenticated on March 10, 2026, without deleted users.

```
GET /v1/organizations/analytics/usage
  ?starting_at=2026-03-10T00:00:00Z
  &ending_at=2026-03-10T23:59:59Z
  &actor_ids[]=apikey_...
  &exclude_deleted_users=true
```

**Wrong filter.** `actor_ids[]` selects by the identity that usage is attributed to (`user_...`, `svac_...` or `apikey_...`). An `apikey_` entry there misses usage on the key that is attributed to a user or service account. `api_key_ids[]` matches everything the key authenticated, regardless of attribution. If keyless usage is wanted too, an empty `api_key_ids[]=` entry adds it, and it carries a null `api_key_id` when grouped by `api_key_id`.

**Missing grouping.** `exclude_deleted_users` requires `group_by[]=actor`. It removes rows where the `actor` is a `user_actor` marked `deleted: true` and always keeps null actors and other actor types.

**End time.** A `starting_at` or `ending_at` in the last second of a minute is treated as the start of the next minute, so 23:59:59 here counts as midnight on March 11. Since `ending_at` is exclusive, writing midnight directly states the intent.

**Pagination.** The author planned to stop when a page returns fewer than `limit` rows. With `exclude_deleted_users` on, a short page is possible before the end; check `has_more` and follow `next_page`.

```
GET /v1/organizations/analytics/usage
  ?starting_at=2026-03-10T00:00:00Z
  &ending_at=2026-03-11T00:00:00Z
  &api_key_ids[]=apikey_...
  &group_by[]=actor
  &exclude_deleted_users=true
```